Claude Code 1.0.27 broadened how the tool works with MCP (Model Context Protocol) servers. It added support for Streamable HTTP MCP servers, brought OAuth support to remote MCP servers of both the SSE and HTTP kinds, and allowed MCP resources to be @-mentioned. Version 1.0.35 followed with support for MCP OAuth Authorization Server discovery.